A crossword-construction app lets a quick model fill grids while a smarter one suggests theme strategy. The developer expected readable suggestions but found a base64-looking string, and wonders which smarter models give plain words.

This is the advisor tool on the Messages API (beta, header `advisor-tool-2026-03-01`), where an executor model consults an advisor model mid-generation. The advisor model decides the format. Five advisors return plaintext in the `text` field of an `advisor_result`: Claude Opus 4.8, Claude Opus 4.7, Claude Opus 4.6, Claude Sonnet 5 and Claude Sonnet 4.6. Any other advisor, such as `claude-opus-5-6`, returns an `advisor_redacted_result` holding its data in `encrypted_content`:

```json
{
  "type": "advisor_tool_result",
  "tool_use_id": "srvtoolu_abc123",
  "content": {
    "type": "advisor_redacted_result",
    "encrypted_content": "EqQBCkYIBRgCIiQ5ZjE0N2M2OC0yYWIxLTRkZTktYjA3ZC1hZTUyMzkxYjhkMmU..."
  }
}
```

The executor can still use that advice. For readable output, the developer needs one of the five plaintext advisors that the executor accepts.